A support engineer moved to a new laptop, and the ticket-lookup tool that he runs locally for Claude now fails to connect. A second tool works but returns far more rows than the cap that he had configured. Both are local MCP servers that he brought over by importing his export file into Claude Desktop on third-party (3P).

The app writes no values of these servers' environment variables into an export, only the variable names. Until he enters the values on the new device, a server might not work, or might run without a limit that he set in a variable. Entering the values addresses both symptoms.

An administrator who doesn't want local MCP servers to move between devices sets `isLocalDevMcpEnabled` to `false`, which keeps them out of both the export and the import.